Claude Mythos 5.2 chooses for itself how much to think. This mode is called adaptive thinking, and on Mythos 5.2 it is always on. The developer's influence comes through the effort parameter, which steers the amount of thinking and defaults to `high` on the Claude API. Extended thinking, the manual mode based on `budget_tokens`, is a different mechanism that belongs to earlier models. Only verified organizations can use Mythos 5.2.